**We already have strict outbound network rules. If we move our Claude browser agent to a hosted browser service, they still cover it, correct?**

They don't. Once a hosted browser sits behind the browser toolset (beta) of the Claude Python or TypeScript SDK, the provider controls both egress, meaning the browser's outbound connections, and host isolation. Your own egress policy has no effect there.

That leaves the request hook in your driver, the code that operates the browser, as the only check you have on the requests the browser makes. Since the network belongs to the provider, find out what the browser's network is able to reach.